The sound-design guidelines of an audiobook studio sit in a private GitHub repository, and a developer is hunting for a special credential that would let an agent pick them up as instructions.

None exists. In Claude Managed Agents (beta), skills (directories with a `SKILL.md` file under the root `.claude/skills`) arrive through a normal repository mount in a cloud sandbox. The `github_repository` resource's `authorization_token` follows the personal access token flow used for any mount, and the token must have access to that repository. In Python, with `client`, `agent` and `environment` defined:

```python
session = client.beta.sessions.create(
    agent=agent.id,
    environment_id=environment.id,
    resources=[
        {
            "type": "github_repository",
            "url": "https://github.com/org/repo",
            "authorization_token": "ghp_your_github_token",
        },
    ],
)
```

The field is `authorizationToken` in the Java and PHP SDKs and `AuthorizationToken` in C# and Go. Anyone who can commit to the private repository can still change its skills.